One request out of a Claude API Message Batch has failed, and the Ruby code needs to report why. The first step is spotting it: the entry's result has the type `:errored`, a Symbol. The second is descending through two nested `error` accessors to reach the error's type. In the Claude Ruby SDK the full expression is `result.error.error.type`.

```ruby
client.messages.batches.results_streaming(batch.id).each do |entry|
  result = entry.result
  next unless result.type == :errored
  puts "[#{entry.custom_id}] #{result.error.error.type}"
end
```